After a long conversation in which an agent studied her game's codebase, Amara wants to try a risky rewrite of the physics loop. She needs all that earlier context, but she doesn't want the experiment to continue the original conversation.

The Python Agent SDK offers `fork_session` in `ClaudeAgentOptions` for this. The `resume` option takes the ID of a session to resume. With `fork_session` at its default of `False`, resuming continues the original session. With `fork_session=True`, the resumed conversation forks to a new session ID instead.

```python
options = ClaudeAgentOptions(
    resume=original_session_id,  # the saved session ID string
    fork_session=True,
)

async for message in query(prompt="Rewrite the physics loop", options=options):
    print(message)
```

She runs the loop inside an `async def` function, and the experiment proceeds under the new ID.